Usage analytics and spend tracking for Claude for M365 apply when users sign in directly with their Claude accounts. They do not cover connections made through a third-party platform, namely Amazon Bedrock, Google Cloud Vertex AI, Microsoft Foundry, or an LLM gateway. In those deployments, usage and spend are tracked through the cloud provider's billing console and the gateway's logging instead.